An online shop's order-status bot on the Claude API costs more per ticket than expected. Its logs show the same order fetched twice and tools called that the question never needed. The system prompt is short, but it includes "verify twice" and "be maximally thorough".

Those two lines are the likely cause. Instructions that trigger actions are the expensive patterns in a prompt. In measurements on benchmark evals, "verify twice" raised per-case cost by 48%, through duplicate lookups and re-deliberation. "Be maximally thorough" raised it by 39%, through unneeded tool calls.

The developer should test removing or narrowing each line, one change per round so the effect is attributable. Cost and quality both need re-measuring on the shop's own eval, because the percentages indicate the shape of the effect and will not necessarily repeat.